A game developer wants an agent to work on his open-source project, which is hosted on GitHub. He has to tell the deployment which repository to use and find out where the code will sit once a session starts.

The `anthropic_beta_deployment` resource of the Anthropic Terraform provider does this through `resources.github_repository`. Its `url` string is the GitHub URL of the repository. Its `mount_path` string is the path in the container where the repository is mounted, and it defaults to `/workspace/<repo-name>`. If he leaves `mount_path` out, the code appears in a folder under `/workspace/` named after the repository.

His repository is public, so an authorization token is optional. Within `resources`, he writes:

```terraform
github_repository = {
  url = "<GitHub URL of the repository>"
}
```